After mapping the counts from a Vi-CELL BLU cell counter, a fermentation-suite data steward is left with columns about cell size and roundness, plus a few describing how the counting was set up. He is unsure whether they are all the same kind of field.

The field classification guide of the instrument-data-to-allotrope skill, in the Bio-Research plugin of anthropics/knowledge-work-plugins, separates them. In the Allotrope Simple Model (ASM), Average diameter (μm) maps to `average_total_cell_diameter`, Average viable diameter (μm) to `average_live_cell_diameter`, and Average circularity to `average_total_cell_circularity`. Three others are marked as data-processing fields: Cell type (`cell_type_processing_method`), Dilution (`cell_density_dilution_factor`) and Min/Max Diameter (`minimum/maximum_cell_diameter_setting`). The guide derives this mapping from the Benchling allotropy library and points to the instrument's parser source code for the authoritative version.